A TRES Finance user who asks Claude to look up a saved contact or search the address book is outside the scope of the contacts export skill. A user who asks to find unknown addresses, list counterparties or external addresses from transactions, prepare a file for importing contacts, or assemble an address book out of transaction history is inside it, because those requests concern new 3rd-party addresses. This boundary is written into the description of `tres-export-3rd-party-contacts`, a skill of the TRES Finance plugin for Claude Code.